Passing the beta header `managed-agents-2026-04-01` yourself is required when a Files API listing is narrowed to one Claude Managed Agents (beta) session. The narrowing is done by the `scope_id` filter on `GET /v1/files` (`scopeId` in Java, `scopeID` in PHP, `ScopeID` in C# and Go). From a terminal the command is `ant beta:files list`; in Python the header goes in `betas`:

```python
files = client.beta.files.list(scope_id="sesn_abc123", betas=["managed-agents-2026-04-01"])
```